`IAuthService` is the authentication interface of the Zoom Meeting SDK for Linux, used after including `auth_service_interface.h`. `CreateAuthService` provides an instance, `SetEvent` registers a listener, and `SDKAuth` receives an `AuthContext` whose `jwt_token` field holds the JWT. In the example from the Zoom plugin for Claude, successful authentication leads to `JoinMeeting()`.

```cpp
#include "auth_service_interface.h"

IAuthService* m_pAuthService;

void OnAuthenticationComplete() {
    JoinMeeting();  // Called on successful auth
}

void AuthMeetingSDK() {
    CreateAuthService(&m_pAuthService);

    m_pAuthService->SetEvent(
        new AuthServiceEventListener(&OnAuthenticationComplete)
    );

    AuthContext param;
    param.jwt_token = token.c_str();  // Your JWT token
    m_pAuthService->SDKAuth(param);
}
```